Two scripts make up the allowed Bash tools when Claude looks for duplicate GitHub issues in the anthropics/claude-code repository: one for viewing, listing and searching issues on GitHub, and one for posting the duplicates comment. They are written as `Bash(./scripts/gh.sh:*)` and `Bash(./scripts/comment-on-duplicates.sh:*)`. Both entries appear under the `allowed-tools` key in the frontmatter of the dedupe command, `.claude/commands/dedupe.md`:

```
---
allowed-tools: Bash(./scripts/gh.sh:*), Bash(./scripts/comment-on-duplicates.sh:*)
description: Find duplicate GitHub issues
---
```